Marcus, a platform engineer, built a fresh environment with wider network access for his team's Claude Tag channel in Slack and switched the channel to it. In the next thread, Claude could reach the sites it needed, but the tools from the old setup script and the usual environment variables were missing.

Marcus had assumed the new configuration would be layered on top of the old one. A Claude Tag session runs on only one environment, which is the sandboxed compute configuration for the channel's sessions.

To fix it, he copies what the work still needs, such as the setup script and environment variables, from the previous environment into the new, more permissive one. The better order is to copy first and then select the new environment under **Advanced > Sessions > Environment** on the channel's page. Environment changes reach new threads, so Marcus tests in a fresh one.